`await` and `await foreach` divide the batch methods of the Anthropic C# SDK into two groups. For the Claude Message Batches API, `client.Messages.Batches.Create` and `client.Messages.Batches.Retrieve` take a plain `await`, and each gives back a batch object. `client.Messages.Batches.ResultsStreaming` is handled differently: its results are consumed one item at a time in an `await foreach` loop.

```csharp
var batch = await client.Messages.Batches.Create(batchParams); // a BatchCreateParams
batch = await client.Messages.Batches.Retrieve(batch.ID);

await foreach (var item in client.Messages.Batches.ResultsStreaming(batch.ID))
{
    Console.WriteLine(item.CustomID);
}
```